A contractor building a Go shift-scheduling assistant for a hotel chain receives two items from the client: a Claude API key, described as not tied to any single workspace, and an identifier beginning with `wrkspc_`. He knows where the key goes but is unsure about the second item.

That identifier is the value for the `anthropic-workspace-id` header, which applies when an API key is not scoped to one workspace. In the Claude API Go SDK, the header is set on the client with `option.WithHeader`:

```go
import (
    "github.com/anthropics/anthropic-sdk-go/v2"
    "github.com/anthropics/anthropic-sdk-go/v2/option"
)

client := anthropic.NewClient(option.WithHeader("anthropic-workspace-id", "wrkspc_..."))
```

The first argument is the header name, and the second is the workspace id, with `wrkspc_...` standing for the real value from the hotel chain. This line contains no key; the contractor keeps that in the `ANTHROPIC_API_KEY` environment variable.